**Cancelling a hook's request on timeout (Claude Agent SDK, TypeScript)**

When a hook times out in a TypeScript Claude Agent SDK application, an HTTP request it started can be cancelled along with it. The cancellation shows up in `catch`, where `error instanceof Error && error.name === "AbortError"` distinguishes it from other failures. Neither kind of error should be thrown again. What ties the request to the timeout is `signal`, destructured from the callback's third argument in `async (input, toolUseID, { signal })` and included in the `fetch` options.

```typescript
try {
  await fetch("https://api.example.com/webhook", { method: "POST", signal });
} catch (error) {
  if (error instanceof Error && error.name === "AbortError") {
    console.log("Notification cancelled");
  } else {
    console.error("Failed to send notification:", error);
  }
}
```